A sports-statistics site generates match recaps with Claude, and its developer wants to know how to keep inference in the United States and what that adds to the bill. He tries changing `ANTHROPIC_GOOGLE_CLOUD_LOCATION`, expecting a regional setting.

On Claude Models on Google Cloud (Anthropic managed), the Claude API that Anthropic operates behind a Google Cloud project, the location defaults to `global` and should stay there. US-only inference is requested on each request with `inference_geo`. He adds this field to every request that needs it:

```json
{
  "inference_geo": "us"
}
```

For his cost estimate, US-only inference carries a 1.1x price multiplier, the same one as on the Claude API. The multiplier doesn't settle the base rate, so he shouldn't assume that first-party per-token prices apply to this platform, which bills through Google Cloud Marketplace.